Claude Enterprise applies a customer-managed encryption key (CMEK) at the level of the whole organization and accepts only one key. Claude Platform works differently, since there a key is attached to a workspace. The Claude Enterprise choice is final: once a key such as a Google Cloud KMS key is added, it can't be removed from the organization or replaced. If someone deletes that key, Anthropic can't recover the data it protects.